# Code review: a workspace provisioning script in Go

The pull request uses the beta organization services of the Anthropic Go SDK (`anthropic-sdk-go`) to create a workspace, populate it and adjust a rate limit. Error handling is trimmed from this excerpt.

```go
var newP anthropic.BetaOrganizationWorkspaceNewParams
var memP anthropic.BetaOrganizationWorkspaceMemberAddParams
var saP anthropic.BetaOrganizationWorkspaceServiceAccountAddParams
var rlP anthropic.BetaOrganizationWorkspaceRateLimitUpdateParams

ws, err := client.Beta.Organization.Workspaces.New(ctx, newP)                              // line 1
member, err := client.Beta.Organization.Workspaces.Members.Add(ctx, userID, memP)          // line 2
account, err := client.Beta.Organization.Workspaces.ServiceAccounts.Add(ctx, workspaceID, saP) // line 3
limit, err := client.Beta.Organization.Workspaces.RateLimits.Update(ctx, workspaceID, rlP) // line 4
```

**Line 1: approved.** `New` creates the workspace with POST /v1/organizations/workspaces, and `ws` is an `*anthropic.BetaWorkspace`. The same service also provides `Get`, `Update`, `List` and `Archive`, and the later lines reach its three sub-services, `Members`, `ServiceAccounts` and `RateLimits`.

**Line 2: change needed.** `Members.Add` expects `workspaceID` as its string, since the request is POST /v1/organizations/workspaces/{workspace_id}/members. It returns an `*anthropic.BetaWorkspaceMember`.

**Line 3: approved.** The workspace ID is right for POST /v1/organizations/workspaces/{workspace_id}/service_accounts, and `account` is an `*anthropic.BetaServiceAccountWorkspaceMember`.

**Line 4: change needed.** This is the opposite mistake. `RateLimits.Update` calls POST /v1/organizations/workspaces/{workspace_id}/rate_limits/{rate_limit_id}, and its string argument is the rate limit ID. The result is an `*anthropic.BetaWorkspaceRateLimit`.

```go
member, err := client.Beta.Organization.Workspaces.Members.Add(ctx, workspaceID, memP)
limit, err := client.Beta.Organization.Workspaces.RateLimits.Update(ctx, rateLimitID, rlP)
```

**Suggestion.** Verify the additions with a GET on the same two paths. `Members.List` takes `workspaceID` and `anthropic.BetaOrganizationWorkspaceMemberListParams` and returns `*pagination.Page[anthropic.BetaWorkspaceMember]`. `ServiceAccounts.List` takes `workspaceID` and `anthropic.BetaOrganizationWorkspaceServiceAccountListParams` and returns `*pagination.PageCursor[anthropic.BetaServiceAccountWorkspaceMember]`.